**Why the download gives up after two minutes**

Working from a rural site on a slow link, Daniel, a field engineer, watches his attempt to fetch a plugin catalog stall and then quit at about the two-minute mark. He suspects the repository is broken.

What he hit is a time limit in Claude Code. A marketplace is a catalog that Claude Code installs plugins from, and cloning one is allowed 120 seconds by default. The same allowance covers re-cloning a marketplace to update it, so the failure can show up on either an add or an update. When time runs out, the message is:

```text
Git clone timed out after 120s
```

A hint follows it, pointing at the environment variable `CLAUDE_CODE_PLUGIN_GIT_TIMEOUT_MS`. That variable raises the limit for a slow connection or a large repository, and Daniel must give its value in milliseconds.